**Telling token errors from fallback model validation errors**

A 400 on a retry after a Claude refusal can come from two places: the check of the fallback credit token (beta `fallback-credit-2026-07-01`), or the fallback model validating the request itself. Status alone doesn't separate them, because token errors are by default 400 responses of type `invalid_request_error`, apart from documented exceptions. The start of the message does. Validation errors from the fallback model carry no token prefix, while all token errors open with `fallback_credit_token:`.